**How do I pick up an earlier conversation saved in Postgres?**

*My agent's chats are being written to Postgres with the example store from the Claude Agent SDK for Python. How do I continue one later?*

Give `ClaudeAgentOptions` both the store, as `session_store`, and the earlier session's ID, as `resume`. The example below uses the reference adapter `PostgresSessionStore`, which is built on `asyncpg` and which you copy into your project:

```python
import asyncpg
from claude_agent_sdk import ClaudeAgentOptions, query

from postgres_session_store import PostgresSessionStore

pool = await asyncpg.create_pool("postgresql://...")
store = PostgresSessionStore(pool=pool)

async for message in query(
    prompt="Continue where we left off",
    options=ClaudeAgentOptions(
        session_store=store,
        resume="previous-session-id",
    ),
):
    ...
```

Replace `"previous-session-id"` with the ID of the session you want to continue, and `"postgresql://..."` with your own connection string.